**Starting before anything is hooked up**

Olu is the only person answering customers at a two-person startup. He has installed Claude's support plugin but linked none of his apps, he has spotted a placeholder he doesn't recognize, and his ticketing tool isn't Intercom.

The README of Anthropic's Customer Support plugin recommends connecting a support platform, a knowledge base and communication tools for the best experience. Without them, the user provides customer context manually, so Olu can still work by typing the customer's details into his request himself.

His other questions lead to one file, the plugin's CONNECTORS.md. It is where to look on seeing unfamiliar placeholders, where to check which tools are connected, and where to find alternative tools in each category. Olu opens it to make sense of the placeholder and to look for support platform options other than Intercom, the included connection.